**Q: Am I right that nav-tieout in Statement Auditor rebuilds the LP's capital account from the NAV numbers, and that it belongs before statements go out?**

Yes on both counts. The `nav-tieout` component of the Statement Auditor plugin, listed in the Claude marketplace, ties an LP statement to the fund's NAV pack. A tie-out here means checking that the statement's lines agree with the NAV pack. To do it, `nav-tieout` recomputes the LP's capital account from the NAV components and flags any line that doesn't agree. On timing, the listing is explicit: "Use before LP statements are distributed." The described result for a line that fails to match is a flag on that line.